**`user.*` events that appear on the stream**

Six user-sent types come back on a Claude Managed Agents session's event stream: `user.message`, `user.interrupt`, `user.tool_confirmation`, `user.tool_result`, `user.custom_tool_result` and `user.define_outcome`. Two cases break the pattern. A `user.interrupt` sent while the session is paused at its budget is accepted and ignored, and it never appears. A `user.tool_confirmation` for a call that closed first is not echoed either. A stream reader therefore sees the client's own events mixed in with agent and session events.